Anything regenerated on each call has two safe destinations in a cached Claude API prompt: out of the prompt entirely, or at its very end. UUIDs, random IDs and timestamps all fall under this rule. Placed early, such a value changes the prefix that prompt caching matches byte for byte. A typical case is a timestamp interpolated into the system prompt header, which leaves everything behind it uncacheable regardless of where `cache_control` breakpoints are set.